**Signing in with Claude: beta status**

Signing in with Claude, the feature that lets people use their Claude account to sign in to a developer's application, is a Beta Service. That label means prerelease software. It is provided under the developer's agreement with Anthropic, such as the Commercial Terms of Service, together with the Service Specific Terms. While the beta lasts, its endpoints, parameters, and behavior can change. The feature might not be suitable for production use.